Server-side fallback's model list spans four Claude families. The feature, in beta on the Messages API, retries a refused request on another model. Fable is represented by Claude Fable 5, Claude Fable 5.1 and Claude Fable 5.2, and Mythos by Claude Mythos 5.1 and Claude Mythos 5.2. Opus has Claude Opus 5, Claude Opus 5.5 and Claude Opus 5.6, while Sonnet has Claude Sonnet 5.5 and Claude Sonnet 5.6. The same ten apply on the Claude API and on Claude Models on Google Cloud (Anthropic managed).